"Where am I wasting money" is a question that PaidSync.ai's Claude plugin assigns to a specific skill. The answer comes as wasted ad spend ranked in dollars. For Google Ads or Microsoft Advertising the input is a search terms export, while for Meta or LinkedIn it is an ads export. The skill described this way in the marketplace listing is ad-waste-finder, part of Google Ads and Meta Ads Skills.